After two weeks of prototyping a tutoring agent on Amazon Bedrock, Dele wants to review only the things he set up himself. His homemade trick was to prefix every name with his initials, and he forgot to do it about half the time.

No naming convention is needed with List Memory Stores (Amazon Bedrock), a beta endpoint of the Claude API. A memory store is a named Managed Agents resource that can be attached to a session. The endpoint has an optional boolean query parameter, `created_by_me`; when it is true, only the memory stores that the caller created come back.

```http
GET /anthropic/v1/memory_stores?created_by_me=true
```

The parameter defaults to false, so a request that omits it is not narrowed by creator. When Dele moves to the next page of results, he has to send `created_by_me=true` again alongside `page`, because the pagination cursor doesn't carry filters.